**Claude Tag notice: "These settings aren't applied while Claude Tag is disabled"**

The notice "These settings aren't applied while Claude Tag is disabled. They're saved and will take effect once it's enabled." can appear on a Slack workspace's or channel's page in Claude Tag admin settings. On the Team plan, the fix is to turn on **Respond in channels** on the **Slack** page. As with every notice that a page's settings aren't applied, nothing set on that page has been lost.